**I assumed an MCP server would return a "not found" error for a missing resource, but I got `-32602`. Is my server broken?**

Your server is likely behaving as the protocol currently expects. In the Model Context Protocol, a missing resource returns the generic error code `-32602` (Invalid Params). The MCP Filesystems Working Group charter plans to define typed errors for resource operations, giving not found, already exists, precondition failed and permission denied as examples. The purpose is that a client can handle a given failure the same way no matter which server produced it. Until that work lands, expect `-32602` for a missing resource.